Hana helps facilitate the StockPilot workshop, where attendees decompose an inventory-management agent using Skills, code execution and a subagent. She wants to know which designs people chose and what they thought of the session, and she asks a colleague where that information ends up.

Both arrive in the same place. According to the submit-solution skill in the GitHub repository anthropics/cwc-workshops, the pull request (PR) that an attendee opens "is how facilitators see what approaches people took, and the description doubles as the workshop feedback form." The commit contains the attendee's `agents/starter/agent.py`. The PR description lists their subagent approach, final eval score, dropped tools and enabled skills, then gives the hardest part of the workshop and one thing they would change. Reading one PR gives Hana an attendee's approach and their feedback together.